**Terse one: open workflow runs are blocking me. How do I close them?**

Two options in Claude Managed Agents (beta). Send a `user.message` asking the agent to stop its dynamic workflow runs, or wait until every run has emitted `workflow_run.status_ended`. Waiting has a catch: a paused run might never end by itself.

Skip `user.interrupt` for this purpose. It ends no run, so `sessions.update()` on the session's `agent` keeps returning 400 with `workflow_run_open` afterwards.

Once the runs are closed, you can change the `agent`. For an archive or a delete, there is one more condition: send the request when the session is `idle`. Note that a `user.message` returns 400 while the session is `idle` with `budget_reached`, so raise or remove the budget before asking the agent to stop.